**`legacy.ran` in `modernize-verify`**

`legacy.ran` is a field in `test-runs.json`, the record that Claude writes during the Code Modernization plugin's `modernize-verify` command. When the legacy system runs, the entry has this shape:

```json
"legacy": { "ran": true, "how": "one line: how the legacy runs here", "why": "" }
```

When the legacy cannot run in the environment, `ran` is `false` and `why` gives the reason. Claude also has to say so plainly, because the proof is then trace-based and the verdict cannot be PROVEN.